**X Content Intelligence: an overview of the plugin**

X Content Intelligence is a plugin listed in the Claude marketplace for working with X, the social network also known as Twitter. Its marketplace listing describes three activities. The plugin scrapes X for insights, it analyzes the trends and tone of communities there, and it generates content that matches them. That generated content takes the form of posts, replies and content calendars. The listing states that the plugin is powered by Apify, and it offers an "Add to Claude" link.

The plugin includes two skills, each a named capability with a description of the requests it is meant for. One is called x-insights and the other x-content-generator.

Scraping and analysis belong to x-insights. According to its description, this skill scrapes and analyzes X (Twitter) content for insights. The description also gives sample requests that call for it. A user might say "scrape X" or "analyze tweets". Someone interested in their own feed might say "scan my X feed". Broader requests include "get X insights" and "what's trending on X".

All five of these phrases ask for information about what is already on X, and none of them asks for new text. Writing is the job of the second skill, x-content-generator, whose name reflects the content generation that the plugin's listing describes.